Basic factual recall at one end and complex, higher-order reasoning at the other mark the range covered by Bloom's Taxonomy, an educational framework for assessment. Generating questions aligned to that framework with 90% accuracy is a result reported in the Claude customer case study on Pratham. The system that reached it is the nonprofit's Anytime Testing Machine, which uses Claude to produce practice exam questions.